For Claude to carry an organization's context from one chat to the next on a Team or Enterprise plan, two switches must be on. An Owner enables the feature in Organization settings > Capabilities, and each staff member then opts in individually at Settings > Memory; nobody has it until they do. Enterprise organizations should decide on retention beforehand, because that setting has an effect on it. Organizations with HIPAA or public-sector agreements can't use it at all. The feature is Claude's memory.